Marisol edits grant applications for a small nonprofit. She spends most of her day in a browser talking to Claude, and on her laptop she sometimes switches to the desktop app. A colleague mentioned add-ons that extend what Claude can do, and Marisol wants to know whether she can use them in the conversation window she already keeps open.

She can. Claude supports installing and using plugins directly in chat. They show up in two places: chat on the web, and the Chat tab of Claude Desktop. Whether Marisol is in her browser or in the desktop app's Chat tab, she can install a plugin and use it there. After installing one, she types / or clicks + to see its skills. Plugins in chat are generally available on the Pro, Max, Team, and Enterprise plans.